The unknown query parameter error in the Claude Platform Compliance API is the 400 `invalid_request_error` returned when a request includes a parameter that the endpoint does not define. The API rejects such parameters; it does not ignore them. The message names the offending parameter, and for a near miss it proposes the defined name:

```text
Unknown query parameter: 'created_at[gte]'. Did you mean 'created_at.gte'?
```

Near misses include bracket notation used in place of a dot and a missing `[]` suffix.